Client-side direct execution, self-managed sandboxed execution and Anthropic-managed execution are the three approaches to implementing programmatic tool calling, the pattern in which Claude invokes tools by writing code. The first runs Claude's code locally in your application. The second runs it in a sandboxed container that you operate. Both live on your own infrastructure. The third is Anthropic's managed version on the Claude API, which uses the code execution tool at version `code_execution_20260120` or later.